The Greenhouse MCP server, the official connector between Claude and a Greenhouse recruiting workspace, offers single-record tools alongside its bulk ones. Its Claude marketplace listing names these among its more than 150 tools:

```
activate_user
add_candidate_note
anonymize_candidate
convert_prospect_to_candidate
create_application
create_applied_candidate_tag
create_approval_flow
create_attachment
create_blocked_spam_source
```

These names are singular, in contrast to the tools in the same list that begin with `bulk_`.